How does an upload say what a file is called and what kind it is? A developer of a Go tool for a dog-training school wonders this while sending Claude both typed session notes and PDF progress reports. The request struct seems to accept only a stream of bytes.

In the Claude API Go SDK, the `File` field of `anthropic.FileUploadParams` takes an `io.Reader`. The Files API upload is multipart-encoded, and the `anthropic.File()` helper attaches the filename and content type for that encoding. Its arguments are the reader, the name and the type:

```go
// plain text
File: anthropic.File(f, "upload_me.txt", "text/plain"),

// PDF
File: anthropic.File(report, "report.pdf", "application/pdf"),
```

Both `f` and `report` come from `os.Open`. Each upload uses one such line in the struct passed to `client.Files.Upload`, which needs SDK 1.65.0 or later and no beta header.